**Q: If Claude can see some connector tools loaded in my session, that's enough for it to tell me how many connectors my account has installed, right?**

It isn't. The `custom-connector` skill in the Claude for Manufacturing plugin says the tools that happen to be loaded in a session are not the account's connector listing. Claude is told never to write "I checked your connector directory" or "three connectors are installed on this account" unless that listing was queried in the same run. Each rung of the access ladder, the ranked ways of reaching a system, is reported in the connection plan by the call that checked it. A rung that could not be checked is recorded as not checked, with the reason.